Raj maintains an old inventory server that speaks only unencrypted HTTP. His approval service says yes and adds a tenant header, yet the client gets a 403 and the server logs nothing.

He has met a rule of `srt-proxy`, the HTTP proxy in Anthropic Sandbox Runtime, where a separate process called the decider rules on each request. An allow verdict that sets headers on a plain-HTTP request, meaning one not read inside a TLS-terminated tunnel, is refused. The client gets 403 with `X-Deny-Reason: plaintext_header_set`, and nothing is sent upstream.

The rule has two purposes: a credential never travels in cleartext, and a request never goes out without a header that its allow relied on.

Raj has two ways forward. His decider can allow such requests without sets, or he can start the proxy with `--plaintext-header-set`, which is off by default.